**A cleanup job that removes blank replies**

A chess-coaching chat mirrors every conversation into its own database, and a nightly script deletes rows with no text. Some of those rows come from analyses that stopped before Claude finished any content block and that the player never asked to continue.

The app uses Claude API message threads with Resumable Messages, a beta feature enabled by the `resumption-2026-10-08` header alongside `message-threads-2026-08-12`. Under that combination, the blank rows belong in the history. If a turn ends with no complete block and the developer doesn't resume it, the turn's `assistant` message stays in the developer's copy of the conversation with empty `content`.

The script should skip `assistant` messages of this kind. The app keeps its own copy in the first place because a thread's server storage expires long before the resumption token does.